While a git rebase, merge, revert or cherry-pick is still in progress, the list of changes next to a Claude Code conversation can look out of date. That is intended: what you see is the last state read from git, which keeps the operation's incoming changes from flooding the view. Finishing the operation isn't enough on its own, since new content arrives with the first refresh afterward, such as Claude's next file edit. The behavior belongs to the diff panel, which `/diff` opens in fullscreen rendering on v2.1.287 or later.